Handing Claude Code a task on a GitHub repository from your phone takes a repository, a branch, and a description of the work. You choose the first two in the Code tab of the Claude mobile app for iOS or Android, write the description, and submit. Doing so starts a cloud session. Two prerequisites apply: GitHub has to be connected, and you need a claude.ai account.